# Troubleshooting: Claude API Agent Loop Misses the Prompt Cache After Long Turns

**Symptom.** An agent on the Claude API puts a `cache_control` breakpoint (the marker that ends a cached prefix) on the last block of each new request. Short turns hit the cache. After certain long turns, the following request gets no cache hit, although the earlier prompt bytes are unchanged and no error is returned.

**Likely cause.** The previous cache entry has fallen outside the lookback window. Each breakpoint checks no more than 20 positions behind itself for a prior entry. If it finds none in that range, the request silently misses.

**Check what the long turn contained.** Count the positions between the new breakpoint and the last block cached by the prior request.

- Parallel tool calls are not the culprit. The Claude API treats an unbroken run of `tool_use` blocks as a single position and an unbroken run of `tool_result` blocks as another. Thirty parallel calls and their thirty results take two positions.
- Sequential tool loops are a common culprit. Each call and each result forms its own run, so a long chain can exceed 20 positions.
- Many text or image blocks in one turn can also push the count past 20.

**Fix.** Choose either approach:

1. In long turns, insert an intermediate breakpoint every ~15 positions.
2. Move the marker to a block that lies within 20 positions of the previous turn's last cached block.

A marker on a content block looks like this:

```json
{"type": "text", "text": "...", "cache_control": {"type": "ephemeral"}}
```